Kwame manages software for a school district's central office. The district hands out a fixed set of skills for the Claude for Office add-in, and he wants no employee creating their own, on any file at all.

He needs an `access_policies` statement with no `resource`. The `resource` is the part of a statement that limits it to particular documents, so leaving it out makes the statement apply everywhere. Such a statement is exactly equivalent to an entry in `disabled_features`, the add-in's flat list of features switched off for everyone:

```json
{ "effect": "deny", "action": "skills.authoring" }
```

With this statement no user may author skills. The `skills.authoring` action covers creating, editing and uploading skills, while running admin-provisioned skills is unaffected, so the district's set keeps working. The claude-for-msft-365-install plugin's access-policies command helps build the value.